`messages_changed` is the `cache_miss_reason` type that Claude API cache diagnostics reports when model, system and tools all match the previous request but an earlier entry in `messages` was altered, reordered or removed rather than appended to. Usually the history was truncated or edited, or assistant turns and `tool_result` blocks were re-serialized differently on resend. The fix is to treat history as append-only and echo assistant `content` and tool results back verbatim.